The system prompt in Claude Code is the set of instructions that Claude reads ahead of your conversation, on every request. It covers how Claude uses tools, how it behaves safely, and how it formats responses, and it forms the first layer of the prompt cache. Two flags change it:

```
--append-system-prompt
--system-prompt
```

The first adds your text to the system prompt. The second replaces the system prompt.